Two sister companies, a craft-beer subscription box and a board-game café chain, share a consultant who is moving their tasting-note and event-blurb generators to Claude Opus 5.6. She has heard the model comes with a rule about how long data is kept and has blocked out a week for each client.

Neither needs it. Claude Opus 5.6 requires 30-day data retention unless an organization is eligible for zero data retention (ZDR), and both clients already fall into a case that works. The beer company is on standard data retention, so nothing changes. The café chain has Enterprise Frontier Safeguards ZDR, an arrangement under which Claude Opus 5.6 can be used.

The extra check is for a third case. Any other ZDR arrangement is called Legacy ZDR, and not every organization on it can use Claude Opus 5.6.